**Q: I'm new to license reviews, so apologies if this is basic. I assumed `/ip-legal:oss-review` only needs to classify the packages we listed directly in our manifest and can skip the rest. Have I got that right?**

No. The quality checklist that the oss-review skill applies before delivering its memo requires that every dependency has a classification, including transitive dependencies where available. Transitive dependencies are the packages that your direct dependencies pull in themselves. The same checklist, in the ip-legal plugin of Anthropic's claude-for-legal GitHub repository, covers packages whose license can't be determined: license-unknown packages must be flagged, not defaulted to permissive. The classes in use are permissive, weak copyleft, strong copyleft, public domain, non-OSI and unknown, so an unidentified license still has a place in the count.